**Upload confirmed, bakers still waiting**

A bakery chain's developer traced a failed update of a recipe-scaling plugin and found that the files were saved. Staff in claude.ai still cannot use its skills.

The Plugins API on Claude Platform treats this with the steps for `registration_pending`, the error meaning that files were stored but the server did not finish registering the version's skills with claude.ai. Other upload failures can leave registration incomplete too, and no field shows it.

First rule out the version's content scan and the plugin's installation settings. If the plugin is not pinned, upload the same files again, which reruns registration and stores one more identical version, normally served at once. Members can then lose the plugin because of content scanning. If it is pinned (setting `served_version_id` pins a plugin), upload a new version and set `served_version_id` to it.